To stop repeat pages, an on-call engineer at a ferry-timetable chatbot proposes deleting each of Anthropic's investigation requests from Amazon S3 once it has been copied into the team's tracker.

That would cause a new problem. Under Enterprise Frontier Safeguards (beta), Anthropic updates a Safety Case file (`review-cases/<id>.json`) in place, for example when the case closes. If it can't find a valid file there, it doesn't write a closed one. The file must not be moved or edited, and it must not be deleted while `status.type` is `open`.

The repeat pages have the same root. An overwrite is another write, so an Amazon EventBridge rule can match one file more than once. The handler should open the file and read `status` before paging anyone: `status.type` is `open` or `closed`, and a `closed` file isn't a new request.